**Q: `failIfUnavailable` is on, and Claude Code launched fine, but it refuses every sandboxed command. Shouldn't it have exited?**

Not necessarily. With `sandbox.failIfUnavailable` set to `true` and `sandbox.enabled` set to `true`, Claude Code exits with an error when the Bash sandbox fails its startup check, which covers platform support and dependencies.

Your symptom matches a different case: the sandbox passes that check and then fails to initialize. When that happens, the session still runs, and Claude Code refuses each sandboxed command. A session that opens normally therefore doesn't prove that the sandbox initialized.

```json
{
  "sandbox": {
    "enabled": true,
    "failIfUnavailable": true
  }
}
```